**Thirteen virtual methods and a rendering choice**

Thirteen virtual methods have to be implemented, and one decision made between SDK-rendered and self-rendered approaches, when a meeting app on the Zoom Windows Meeting SDK uses Custom UI. The methods are documented under the title Interface Methods and the decision under SDK-Rendered vs Self-Rendered. Both documents, and the count of 13, belong to zoom-meeting-sdk-windows, a skill of the partner-built Zoom plugin in Anthropic's knowledge-work-plugins GitHub repository.